A contractor named Dev wants help sorting new inquiries, but he has never written down what makes a job worth taking, and he has no patience for a long setup form. His deals are in HubSpot and his books are in QuickBooks.

When no qualification criteria exist yet, the speed-to-lead skill in Anthropic's Small Business plugin tells Claude not to open with a questionnaire. Claude is to derive a draft from evidence, namely closed-won deals in HubSpot and paying customers in QuickBooks, then show it and ask for one correction pass. The skill's sample draft reads:

```
From your last 40 closed deals, it looks like you take on:
  Commercial, 3+ buildings, within 30 miles, jobs over about USD 2,000.
  Residential emergency calls you take but they rarely repeat.

Anything I've got wrong?
```

Dev answers once. In the skill's words, "One question, one answer, done. That is the whole setup."